**SurveyMonkey plugin for Claude: which tools deal with responses?**

Four of the 20 tools on the SurveyMonkey plugin's Claude marketplace listing cover collecting and analyzing responses:

```
create_weblink_collector
get_response_count
get_responses
get_response_summary
```

On the collection side there is `create_weblink_collector`, the only tool in the list with "collector" in its name. The three `get_` tools are named for the count of responses, the responses themselves and a summary of them. Together they correspond to the second and third parts of the listing's summary line, "Design surveys, collect responses, and analyze results." The listing also says that users can analyze responses and uncover trends in SurveyMonkey from Claude.